Receiving `API key is invalid.` (HTTP 401, type `authentication_error`) from the Claude Compliance API means the value in the request matches no usable key. Truncation or alteration while the key was being stored is one example of how that happens. The check is to set the value the client sends beside the secret saved when the Compliance Access Key or Admin API key was created. If the saved copy is itself wrong, create a new key, since the full secret appears only once.